Players of a text adventure have been exploring a haunted castle for an hour, with Claude as narrator, and the long transcript sits in the prompt cache. When the party's torch burns out, the narrator should stop describing anything visible, and the developer wants to keep the cached history.

The Claude Messages API handles this with a mid-conversation system message, available on supported models only. It is a message with `"role": "system"` placed directly after a user turn, and adding it doesn't invalidate the prompt cache for the content before it.

```python
messages = [
    # earlier turns, unchanged
    {"role": "user", "content": "We walk down the cellar stairs."},
    {"role": "system", "content": "The torch is out. Describe only sounds and smells."},
]
```

The message isn't a one-time signal. Every later request keeps it in that same position in `messages`. These messages also have placement rules, which the developer checks along with model support.